Sometimes a project needs a newer language version or newer AWS SDKs and no change of platform. For code written in Java, Python, or Node.js, that kind of upgrade is handled by AWS Transform, the Claude marketplace plugin that also carries out platform migrations like mainframe COBOL to Java.